Nadia runs a long data-cleaning agent. An hour in, she gave it a spreadsheet export ability. After the conversation was condensed into a summary, Claude seemed to know only the abilities it started with, and nothing in her code had flagged a change.

This matches a rare case in the Anthropic TypeScript SDK's tool runner, `BetaToolRunner`, when tools are changed through `addTools()` and `removeTools()` under the `inline-tools-2026-09-15` beta. A compaction response, which summarizes earlier messages, can come back without `tool_changes` even though those messages added or removed tools. The model then goes back to the tools in the `tools` parameter, and the runner doesn't detect it.

To restore the change, Nadia repeats the call after that compaction:

```ts
runner.addTools(exportSpreadsheetTool);
```

The same applies to removals: for a tool she had taken away, she calls `removeTools()` again.